An application running inside a VPC (virtual private cloud) on AWS can be connected to the endpoint of Claude Platform on AWS, which lives at `aws-external-anthropic.{region}.api.aws`. Anthropic operates the platform behind that endpoint, and the supported AWS service for linking a VPC to it is AWS PrivateLink.